**A conversation on a first day with Managed Agents**

Tomasz had a blank editor open and a request for an agent that drafts meeting agendas. His colleague Ines stopped by.

**Tomasz:** I don't know yet what this agent's configuration should look like. Do I have to guess in code?

**Ines:** Not with Claude Managed Agents. The Claude Console has a visual agent builder at https://platform.claude.com/workspaces/default/agents/create/, where you can iterate on the configuration interactively before you write a line. It's in beta whichever model you pick, and Managed Agents is a beta on the Claude API and Claude Platform on AWS.

**Tomasz:** Our team wrote a custom skill for agenda formatting. Can I only attach Anthropic's own?

**Ines:** Both kinds work. The Skills field attaches Anthropic skills or custom ones, and it takes them from our organization's library.

**Tomasz:** Then I suppose I need a script to try the agent out.

**Ines:** Console has an inline session runner for that. Once the agent is configured, you start a test session, send it messages and watch the event stream. You never leave the page where you set it up.

**Tomasz:** And when I'm happy with the agendas?

**Ines:** You copy two values out of Console, the agent ID and the environment ID. Your code references both of them when it creates sessions.

**Tomasz:** So the order is configure in the builder, test in the runner, copy the IDs, create sessions from code.

**Ines:** That's the whole sequence.